**Q: Checking my understanding: Anthropic's pia-generation skill goes beyond GDPR and state privacy statutes to industry-specific laws too?**

That's correct. The pia-generation skill in the claude-for-legal privacy-legal plugin, which drafts Privacy Impact Assessments, tells Claude to research any regime-specific basis or disclosure rules under sectoral regimes where they apply. The examples it names are HIPAA, GLBA, COPPA and FERPA, and the list is open-ended.

Two cautions accompany the skill's legal-basis checks. Claude is told to verify currency, because statutory definitions and bases are amended often, and to flag uncertainty for attorney verification. The research is meant to rest on the currently operative framework, with primary sources cited.